Jun, a marketing coordinator, is surprised to find a new file in his Drive after a conversation with Claude. He had checked the Google Drive connector's **Tool permissions**, the tools that make changes said **Needs approval**, and yet no prompt appeared.

The likely cause is **Permission mode**, a setting that some message boxes have. In **Auto**, Claude can use a **Needs approval** tool without asking, unless an automated check flags the action as risky. New conversations can start in **Auto**, so Jun may never have chosen it.

That check isn't a guarantee, because it can miss risky actions. Selecting **Skip all approvals** in Cowork removes the check as well. To approve each Drive change himself, Jun sets **Permission mode** to **Manual**, which can also read **Manually approve**, before he asks for a change.